Send Events is the operation in the Claude Platform's beta Bedrock API that delivers events to a session. It also tries to start the session's sandbox if none is running. One exception applies: a request that holds only `user.interrupt` events makes no such attempt. The method is `POST`, on the session's events path.

```
POST /anthropic/v1/sessions/{session_id}/events
```